**Authenticating a request for the legacy cost report**

To authenticate a request for an organization's daily Claude API costs, Anthropic's example places the API key, read from the shell variable `ANTHROPIC_API_KEY`, after the word `Bearer`. The resulting header is `Authorization: Bearer $ANTHROPIC_API_KEY`. Alongside it the request states the version `2026-10-21` in the `anthropic-version` header.

```bash
curl -G https://api.anthropic.com/v1/organizations/cost_report \
    -H 'anthropic-version: 2026-10-21' \
    -H "Authorization: Bearer $ANTHROPIC_API_KEY" \
    -d 'starting_at=2024-10-30T23:58:27.427722Z'
```

These headers go to `/v1/organizations/cost_report`, the Get Cost Report endpoint. It is legacy, and its replacement for new integrations is `GET /v1/organizations/analytics/cost` in the Usage and Cost Analytics API.